A controller at a consulting firm has the Claude invoice in hand and needs to explain which teams produced it. He would also like Claude spending to appear in the same finance dashboards as every other cost.

Claude Enterprise usage analytics answer the first need. They break spend down by person, team, and model, and Anthropic says the data exports closely match invoices, so usage can be better reconciled with a bill.

The Analytics API answers the second. It makes the same data available to systems a team already uses, and it can be connected to business intelligence tools, finance systems, and internal dashboards. Anthropic's August 2026 cost guide says this lets Claude spend be evaluated alongside other costs in work like budgeting and forecasting.